Signup popups, triggers, audience targeting, content gates and embedded signup forms are among the topics one Claude marketplace plugin claims to handle. Its listing adds lead magnets, ebooks, landing pages, lead generation and general email list building to that coverage. The plugin making these claims is Email List Growth - Automations.app, a bundle of 16 skills on claude.com.